**Is there a bulk way to load a few hundred cost codes as project tag values?**

*I tried to picture passing a list to the Admin API, but I only see one `value` argument.*

One value per request is how it works. In the Admin API for Claude Enterprise project tags (beta), each request that adds a value to a tag key's list carries a single value, such as `CC-4410` for a tag key named `cost_code`. A tag key is the category you report claude.ai project spend on. To load many values at once, have an organization owner import a CSV file from the tags page in claude.ai, at https://claude.ai/admin-settings/tags. If you stay with the API, send a separate request for each code.